**Q: Our service account is a member of three workspaces. When it calls the Claude API with a federated token, whose rate limits apply, and where does the usage show up?**

Both follow the single workspace that the token is scoped to. A token from Workload Identity Federation is always scoped to exactly one workspace, however many the service account belongs to. It follows that workspace's rate limits and usage attribution, the same way an API key does.

Which workspace that is gets settled at the token exchange. A federation rule enabled for one workspace scopes the token to it. A rule enabled for several, or for all, requires the exchange request to pick one with `workspace_id`.